**Q: Support-ticket triage on the Claude API. I need a category and a priority, but I get an essay first. Fix?**

Specify the output shape in the prompt, ideally with an example, and Claude stops narrating its way to the answer:

```
Reply in this form only:
Category: billing
Priority: high
```

Output tokens are written one at a time, so the narration that disappears is time you no longer wait. The risk is that a shape can also cut content the task needs. If your support staff rely on a line explaining why a ticket is urgent, the format above removes it. Validate the shape on your eval, meaning your scored test tasks, before you ship it.